**Three design habits for tools used in programmatic tool calling**

Programmatic tool calling on the Claude API (code execution tool `code_execution_20260120` or later) means that Claude deserializes tool results in code, as in this Python line:

```python
file_info = json.loads(await get_file_info({"path": path}))
```

Tools built for it should describe their output in detail, covering JSON structure and field types. They should return structured data, since JSON and other machine-readable formats work best for programmatic processing. Responses should also be concise, limited to necessary data so that processing overhead stays low.